`external_storage_id`, at `inference_data_privacy.safeguards_storage.external` in the Anthropic Terraform resource `anthropic_beta_workspace`, is the External Storage ID, a String that starts with `estrg_`. Through Claude Platform on AWS, storage whose `provider_config.type` is `aws` has its bucket ARN as its ID instead. That form is `arn:<partition>:s3:::<bucket_name>`, where `<partition>` is the partition of the bucket's region.

```terraform
safeguards_storage = {
  external = {
    external_storage_id = anthropic_beta_external_storage.example_beta_external_storage.id
  }
}
```